fal Agent can generate four kinds of creative asset: images, videos, audio and 3D content. fal's Claude Marketplace listing says the agent creates them "using leading generative models" and names the capability "Generate creative assets." The agent itself is powered by Claude and built on the fal generative media platform, whose API gives it access to generative media models.